**`roles/claude.admin`: more than a self-hosted worker requires**

`roles/claude.admin` is accepted for the worker that executes tools in a self-hosted Claude Managed Agents (beta) environment on Claude Models on Google Cloud (Anthropic managed). It brings organization-level access along with it, which goes past `roles/claude.user`, the role that the worker actually needs on the project. The worker's role spans every workspace in the project. Teams that must not share access therefore each need a project to themselves, and a separate project also means a separate Anthropic organization.